The wording of the error separates two causes of a 400 right after a Claude API conversation moves to another model. If the text names the `thinking` field, the new model has refused that configuration, and the replayed thinking blocks are not the problem. Resend the same `messages`, this time with a `thinking` setting and message shapes accepted by each model along the route. An error of this kind comes from request validation, and it should not be counted as a preserved-thinking binding failure.